A security lead at a regional water utility has a pile of scanner reports, each listing small problems in separate files, and she wonders whether an intruder could get in through the spaces between her newer applications and the decades-old systems they connect to. Anthropic addressed this kind of question in an October 6, 2026 article about Comcast and Booz Allen. Its view was that as models with the capabilities of Claude Mythos become part of everyday security work, organizations can examine their own systems the way a skilled attacker would. The method it described is tracing how code, configuration, and legacy components interact, then closing the gaps between them before anyone else finds a way through. Anthropic noted in the same article that existing tools can identify single vulnerabilities in a silo, while exploit chains, which link several individually minor weaknesses into a serious path, are much harder to trace.